Price/volume decomposition is, in the words of the variance-analysis skill in Anthropic's finance plugin, "the most fundamental variance decomposition." The skill applies it to revenue, cost of goods and any metric that can be expressed as Price x Volume. The volume effect values the change in units at the budget price, and the price effect values the change in price at the actual volume:

```
Volume Effect  = (Actual Volume - Budget Volume) x Budget Price
Price Effect   = (Actual Price - Budget Price) x Actual Volume
```